**`plugin_ids_incomplete` set to `true`: example causes**

`plugin_ids_incomplete` warns that `plugin_ids_added` and `plugin_ids_removed` might leave plugins out of `ccr_agent_proxy_profile_updated`, the Activity Feed event for a Claude Tag Bundle change. It's `true` in cases such as these:

* A list was cut at 100 plugins.
* An entry removed from the Bundle wasn't a valid plugin ID.
* The organization uses a customer-managed encryption key or couldn't be checked for one, and both lists can then be empty.

The Claude Tag API is in beta and is for Claude Enterprise organizations only.